`AbortSignal` is the third argument that the Claude Managed Agents reference custom tool loop (TypeScript, beta sessions API) passes to both developer-written functions:

```typescript
text = await callTool(call.name, call.input, signal);
const approved = await approvedByUser(call.name, call.input, signal);
```

`callTool` runs a custom tool and `approvedByUser` asks a person to approve a call. Each should stop when the signal aborts. In the simpler streaming loop for custom tools, the same functions take only `name` and `input`.